**I like separating storage by purpose, so for EFS I planned one bucket for the encrypted data and another for readable cases. Any reason not to?**

Plan on a single bucket. Enterprise Frontier Safeguards (EFS, in beta) has two bucket roles: the Safety data bucket, which holds encrypted Sealed Safety Data, and the Case bucket, which receives readable Transcripts and Safety Cases. One bucket can fill both roles. When a workspace uses both **Sealed Safety Data storage** and **Safety Case and Transcript storage** in the Claude Console, select the same bucket in each. A different bucket might not receive Transcripts and Safety Cases, and the save can still succeed, so a successful save won't tell you that the split works.